Resend appears as a connector in the Claude marketplace, where its listing opens with the line "Email for developers." The company presents itself as a service for delivering two kinds of mail at scale, transactional emails and marketing emails. The same listing carries Resend's own pitch, which calls the service "The best way to reach humans instead of spam folders." The listing page also has an "Add to Claude" link.